**My skill's frontmatter is down to the six spec fields. So it will behave the same in claude.ai chat as in Claude Code?**

Not necessarily, because the frontmatter is only part of `SKILL.md`. The body, the Markdown instructions below the frontmatter, can rely on features that belong to Claude Code alone. Dynamic context injection is one example: Claude Code adds it on top of the Agent Skills open standard. Such Claude Code-only body features don't function in claude.ai chat or through the API.

Limiting frontmatter to `name`, `description`, `license`, `compatibility`, `metadata` and `allowed-tools` gets you past the unexpected-key error at upload. Review the body separately, and make sure the instructions still work without any Claude Code-only feature before you depend on the skill in claude.ai chat or the API.